`fallbacks=[{"model": "claude-opus-4-8"}]` makes Claude Opus 4.8 the model that the Claude API re-runs a request on when Claude Fable 5.2 declines it on policy grounds. Because the feature is in beta, the Python SDK call uses the beta namespace and a flag:

```python
response = client.beta.messages.create(
    model="claude-fable-5-2",
    max_tokens=16000,
    betas=["server-side-fallback-2026-07-01"],
    fallbacks=[{"model": "claude-opus-4-8"}],
    messages=[{"role": "user", "content": "..."}],
)
```

This array form also accepts `server-side-fallback-2026-06-01`; any other `server-side-fallback-*` value returns a 400. The Batches API, Amazon Bedrock, Vertex AI and Microsoft Foundry do not support the parameter, and Claude Platform on AWS is not listed.